Priya handles cloud finance for a 60-person engineering group, and her AWS bill shows all Claude usage on Amazon Bedrock under one identity. She has been guessing each person's share from a spreadsheet.

The single identity is the default behavior of the Claude apps gateway, the server configured by `gateway.yaml` that signs developers in and forwards their model requests. It signs Bedrock requests with one credential, so AWS sees every developer under a single IAM principal.

Per-developer AWS cost attribution fixes this. An administrator adds `session_name: email` to the Bedrock upstream's `assume_role` block, which names the IAM role the gateway assumes. The gateway then signs each developer's model requests with that developer's own assumed-role session, named by their email. The gateway must run Claude Code v2.1.281 or later.